**Why a file-managed agent stops applying after a direct update**

A developer changes an agent's model with an SDK call such as Python's `client.beta.agents.update()`, and the next attempt to apply the agent's file is refused. In the Claude Managed Agents beta, this is how `ant apply` responds when an agent that it manages has been updated some other way. To avoid the refusal, write the `model` object (the new model ID plus the settings to keep) into the file that `ant apply` uses for that agent.